A manufacturer connects Claude to its parts catalog through a Claude Enterprise MCP tunnel. One tunnel client is stuck waiting, and its log contains `relay reports this tunnel at capacity`. The team suspects a leftover test install is still connected to the same tunnel.

That line means the tunnel client was refused at the limit, and the fix is to make room. The team stops a tunnel client that it doesn't need, such as the test install's, and stays below the limit listed in the tunnel maximums. On Helm, another way is to lower `gateway.replicaCount` in `values.yaml` and apply the change.

A Helm rollout adds a pod. If the manufacturer has to run at the limit on Helm, it changes the rollout strategy.